**Q: I figured Zoom's emergency address APIs would be under plain `phone:write`. Is that where they are?**

They are not. In the classic OAuth scopes reference of the Zoom plugin's `oauth` skill (`partner-built/zoom-plugin` in `anthropics/knowledge-work-plugins`), the Zoom Phone APIs that change emergency data are associated with `phone:write:admin`, and the `phone:write` list contains none of them. The admin scope covers "Add an emergency address" and "Delete an emergency address". For locations, it covers "Batch add emergency service locations", "Update emergency service location" and "Delete an emergency location". The reference describes `phone:write:admin` as "View and manage all users' phone information".